# Incident review: a stricter proxy policy broke Claude Code

An example company switched its proxy to default-deny for developers who sign in to Claude Code with claude.ai accounts. Three rules turned out to be too narrow.

**Exact path matching.** The rule for `api.anthropic.com` allowed only the path `/v1/messages`. Claude Code can also send model requests to paths under `/v1/messages/`, so a path-based rule has to match the prefix. The review also recorded that the host carries more than Claude API requests: the WebFetch domain safety check, feature flag fetches, and telemetry event logging go there.

**One host for sign-in.** The policy listed `claude.ai`, which handles account authentication, and nothing around it. Sign-in opens a `claude.com` page that redirects to `claude.ai`, and pre-approved WebFetch documentation lookups reach `claude.com` from the CLI. After that host was opened, users saw "Couldn't finish loading", because the authorization page's scripts come from `assets-proxy.anthropic.com`. Some then hit "couldn't verify your browser", traced to `hcaptcha.com` and `*.hcaptcha.com`, which serve the hCaptcha check for claude.ai and Anthropic Console accounts. The team added `captcha.claudeusercontent.com`, used by that check for claude.ai accounts. Others saw "Incompatible browser extension or network configuration", the message claude.ai's Cloudflare browser check shows when `challenges.cloudflare.com` is blocked and it can't finish.

**Connectors overlooked.** The policy authors assumed connectors were opt-in. MCP connectors from claude.ai, administrator-configured ones included, are enabled by default for claude.ai-authenticated users, and their traffic routes through `mcp-proxy.anthropic.com`. The company allowed the host. A team that doesn't want connectors can set `ENABLE_CLAUDEAI_MCP_SERVERS=false` or the `disableClaudeAiConnectors` setting, which stops Claude Code from fetching them.